A manager asks the engineer of a fleet-dispatch agent on Claude Mythos 5.2 for one figure to track before and after a cleanup. The engineer also needs a way to find the offending code.

Preserved thinking on the Claude API invalidates every `thinking` block that follows an edit to something already sent. For measuring it, the baseline is the share of conversations that have a first break: 6 broken out of 30 replayed is 20 percent.

For locating the cause, the first-break turn is what gets compared against the harness code. The engineer logs a client-side digest per request, hashing the canonical `system`, the name-keyed `tools`, and `messages` up to each replayed thinking block. The request where that digest changed is the request right after the edit, so the code that ran just before it is the place to look.